**SAML is configured on our Claude Enterprise plan. How do I get OneLogin to create and remove Claude accounts automatically?**

Turn on SCIM provisioning, which is available on Claude Enterprise plans and eligible Console organizations only. In the Claude application in OneLogin:

1. Open the Provisioning tab and switch on Enable provisioning.
2. Enter the SCIM Base URL and Bearer Token shown in the WorkOS setup flow, in your Claude organization's settings.
3. Enable Create user, Delete user, and Update user.
4. Under Entitlements, map the email attribute to the OneLogin field that SAML already uses.
5. Click "Save".

Take care with step 4, because SAML and SCIM must send the same email value. Team plans skip this procedure and can use JIT (just-in-time) provisioning.